Twenty turns into tracing a family line, a genealogy app's user unlocks a parish-records lookup. The developer pushes its definition onto the end of `tools`, reasoning that adding at the end changes nothing earlier. On Claude Opus 5.5, the Claude API then drops the earlier reasoning or fails the request.

The cause is preserved thinking. Each `thinking` block carries a `signature` recording the system prompt, tool set and prior messages, and the API compares that prefix on later requests. A regular tool belongs to the compared set, so it must never be appended mid-conversation.

A deferred tool is treated differently: one marked `defer_loading: true` that nothing has referenced yet lies outside the compared prefix. Append the lookup with `defer_loading: true`, then announce it with a `tool_addition` block in an appended `role: "system"` message that follows a user message (beta `mid-conversation-tool-changes-2026-07-01`).